**We confirmed our layout a while ago and have since installed a new machine. Where will it turn up on the floor schematic?**

It will not be placed on the schematic. The floor view in Claude for Manufacturing's daily-production-report skill lists an asset added after the layout was confirmed under *Not on the floor plan*, below the drawing, with the note *"new since the layout was confirmed"*. The skill does not choose a position for it. Listing it this way keeps a stale layout from silently hiding a machine that was added recently. A changed floor is handled through a new setup turn, in which the layout is confirmed again.